**The host for List Agent Versions (Amazon Bedrock)**

List Agent Versions, the beta Managed Agents endpoint of the Claude API on Amazon Bedrock, is called on a regional Bedrock host in its example request. The AWS Region is part of the hostname, and the agent's ID is part of the path. With the shell variables `$AWS_REGION` for the Region and `$AGENT_ID` for the agent, the URL is:

```
https://bedrock.$AWS_REGION.amazonaws.com/anthropic/v1/agents/$AGENT_ID/versions
```